An engineer keeps an internal wiki table of the Claude API features that her recipe-planning app uses. The app recently started letting the API drop outdated pantry lookups from long chats. She fills in one data-handling column and is tempted to copy the same answer into the next.

The feature in that row is context editing, the beta capability that clears tool results or thinking blocks from conversation history. It is used on `/v1/messages` with `context_management` and the header `context-management-2025-06-27`. Its two data-handling statuses differ, so copying would make the table wrong. For zero data retention, context editing is eligible, with restrictions that apply to Covered Models. For HIPAA, context editing is not eligible. The first status does not imply the second, so her row should read "Eligible (restrictions apply to Covered Models)" in one column and "Not eligible" in the other.